Evidence about where math students struggled is requested only once the default tiered plan is already in the teacher's hands. At that point Claude asks whether the teacher has exit ticket results, diagnostic scores or notes on sticking points, and gives two examples: students who grasped the concept but lost the procedure, and students unsure what the concept means. This after-delivery request is the formative-assessment (FA) follow-up prompt under rule R8 of the math reference in the `k12-lesson-differentiation` skill, found in the GitHub repository anthropics/k12-teacher-skills.